Mei-Lin presents new robotics products to buyers and wants a virtual showroom that she runs herself. She needs to decide what is on stage and what is highlighted, and the room should respond as things happen during the live session.

The partner-built Zoom plugin, in Anthropic's knowledge-work-plugins GitHub repository, calls this scenario "product demo theaters". It is the fourth of the plugin's five scenarios for using the Zoom Video SDK with Unity. These theaters are interactive demo rooms controlled by the host, which is the part Mei-Lin would play.

The mechanism that the plugin names is event callbacks, which are functions that run when an event occurs. In its words, "Event callbacks drive stage, spotlight, and audience states." Her developer would therefore treat the stage, the spotlight and the audience as three kinds of state in the Unity room and have callbacks drive each of them.